**A wait of zero seconds**

Claude calls `wait` together with another tool while a build is still going, so the application answers at once and has no late result to include. Anthropic's recommended wording on the Claude Messages API fills in the held time as a whole number, here zero:

```json
{ "type": "tool_result", "tool_use_id": "toolu_02", "content": "No news. The wait ended after 0 seconds." }
```

The template in async tools is `No news. The wait ended after {seconds} seconds.` With no late result and nothing left running, the text would be `No call is running.`